**A PR comment that ends with "Generated by Claude Code"**

A single plain comment on a `github.com` pull request, posted under a developer's own GitHub account, listing bug findings and ending with "Generated by Claude Code", is what Claude Code's ultrareview produces when the developer has it post results. That comment neither approves the PR nor counts as a review. Ultrareview is the multi-agent cloud review started with `/code-review ultra`, currently a research preview, and it supports posting from v2.1.227 onward. Only pull request reviews can be posted. Results from a branch review stay inside the session.